"Where do I actually change what this role can do?" A newly hired systems administrator at an architecture practice has been asked to let the office accountant into the billing area of the firm's Claude account. He knows the firm is on an Enterprise plan, but he has not yet found the right screen.

The place to go is Organization settings > Roles. Custom roles on Claude Enterprise plans are edited there, and that includes their admin permissions, which give members access to specific administrative areas such as billing or privacy without making them Owners.

The path has two steps: open Organization settings, then choose Roles. From there the administrator edits the custom role meant for the accountant so that it includes billing access. He has no need to promote the accountant to Owner to complete the request.